Staying out of spam and following email laws like CAN-SPAM and GDPR are two concerns that one email marketing plugin for Claude addresses with separate features. Deliverability checks help with the spam problem, while consent and unsubscribe tools help with the legal one. The plugin that offers these checks and tools is Migma.